A developer for a restaurant-menu generator has cleared a full disk and is ready to bring the stack back up. The open terminal is the one used earlier for API testing, with credentials still exported.

In self-hosted Claude Managed Agents on Docker Compose, Compose would pass those values to the server, which uses them for model calls. Clear them before restarting PostgreSQL and the stack:

```bash
unset ANTHROPIC_BASE_URL ANTHROPIC_API_KEY ANTHROPIC_AUTH_TOKEN
```

Two more settings depend on the stack. If it uses extra Compose files, `COMPOSE_FILE` must list all of them, counting `docker-compose.yml` and any `docker-compose.override.yml`. One example is:

```bash
export COMPOSE_FILE=docker-compose.yml:docker-compose.egress.yml
```

If the stack has a custom project name, export that name as `COMPOSE_PROJECT_NAME` in the same terminal.